Receiving the single active speaker as H.264 video in HD 720p at 25 frames per second takes four settings in Zoom RTMS. H.264 is codec 7, HD 720p is resolution 2, the frame rate is given directly as 25, and single active speaker is data option 3. The partner-built Zoom plugin in Anthropic's knowledge-work-plugins repository uses these values in its example of a complete media configuration, where they form the `video` block of `mediaParams`:

```javascript
video: {
  codec: 7,         // H.264
  resolution: 2,    // HD 720p
  fps: 25,
  data_opt: 3       // Single active speaker
}
```